CREparser Deal Review, a connector in the Claude marketplace for commercial real estate deal documents, names its lease tools with the prefix `lease_` and its loan tools with the prefix `loan_`. Its listing shows three tools for leases and two for loans, five in total:

```
lease_save_template
lease_show_abstract
lease_validate_abstract
loan_show_abstract
loan_validate_abstract
```